Git commands keep working inside a linked git worktree even when Claude Code limits the reads of sandboxed commands. The reason is that the repository's common `.git` directory remains both readable and writable to those commands whenever the session's working directory is such a worktree, including one entered mid-session by Claude Code. This allowance is part of the read block that `permissions.blockReadsOutsideWorkingDirectories` turns on, a key that needs Claude Code v2.1.257 or later and covers commands when sandboxing is enabled.